Three colleagues on one busy network compare error text after Claude Code fails to read web pages for them. Each sees different wording, and Ahmed, who handles internal support, suspects three separate problems.

All three may share one cause, reported differently by Claude Code version. The WebFetch tool checks each hostname against Anthropic's domain safety blocklist, and that check can be rate-limited (HTTP `429`):

* Before v2.1.285, a rate-limited check was reported with the `Unable to verify` message, which also covers failed or timed-out checks.
* Before v2.1.286, the dedicated message said the check was `temporarily rate-limited` and advised `Retry after about a minute; retrying sooner will fail the same way.`
* From v2.1.286, it says the check `is rate-limited`, warns that the shared limit can stay exhausted for minutes, and allows one later attempt.

Ahmed should compare each colleague's version before blaming the firewall.